A developer's personal Claude Code plugin greets her using account details. On her work machine the lookup comes back denied.

The sec-default mod is seated there. At `session.identity` it refuses a caller in the `user` tier, the tier of plugins a person installs, so the call resolves with `deny`. Every other caller continues past that tier, meaning her plugin neither calls, sees nor answers the event.

Where sec-default is not seated, things differ by design. A person's hook sits above `privacy` and can see or answer a call that no organization's mod made; with `privacy` off too, a person's plugin is answered. What it sees includes `accountId` and `accountCreatedAt` and, under a pin, the organization's fields and the pinned `email`. The address already reaches a person's plugin at `prompt.context`.